**Telling an empty result from a failed check in Infor M3**

A skill in the Claude for Manufacturing plugin has to separate three outcomes when it lists records from the Infor M3 ERP: nothing was found, the value is zero, or the check failed. M3 complicates this by returning emptiness as an error. The plugin's ERP connector file draws the line by message. Only one list-call error means an empty result, and it must not be shown as zero (see `absent-is-not-zero.md`) or as a failure: "Record does not exist". Anything else is a failed check, named alongside the call that produced it.